A container runtime, a socket relay for bridging to the proxy and a fast search tool for detecting deny paths are needed before sandboxing works on Linux. The packages that fill those roles are `bubblewrap`, `socat` and `ripgrep`, in that order, and Anthropic Sandbox Runtime (srt) requires all three. Fedora users run `dnf install`, Ubuntu/Debian users run `apt-get install`, and on Arch the commands are:

```bash
pacman -S bubblewrap
pacman -S socat
pacman -S ripgrep
```